An engineer at a legal services company maintains a hand-written cycle that asks Claude for a next step, runs a tool and passes back the result. He likes how Claude Code behaves and would prefer to reuse whatever drives it for his contract agent.

Anthropic released the Claude Agent SDK for this purpose. It gives developers tools to build their own agents on the same machinery that runs Claude Code, Anthropic's agentic coding tool, instead of maintaining a homegrown loop. That machinery is the Claude Code harness, which includes the loop, tool execution, subagents and context management.

Anthropic says that for a lot of teams this was when agents became practical. Its reasons are that the harness arrived already tuned for Claude, with infrastructure primitives, and that it kept improving as Claude Code did.